**Lifecycle of a stdio connection in the Python MCP tutorial client**

The Model Context Protocol (MCP) lets an application, the client, use tools that a separate program, the server, provides. The Python chatbot client from the MCP "Build an MCP client" tutorial (Python 3.11 or higher, Python MCP SDK 2.4.0 or higher) shows that relationship from start to finish.

One class, `MCPClient`, owns three things: the connection to the server, the list of tools, and the conversation. The Anthropic client that calls Claude is absent at first and is constructed only when something needs it. As a result, connecting to an MCP server requires no Anthropic API key.

The connection begins with a command. Any command that starts a stdio server is accepted along with its arguments, and the client runs it as a subprocess. The client speaks the newest MCP protocol version that it and the server both support; with an older server it falls back to the `2025-11-25` handshake. Once the connection is open, the client lists the tools that the server offers.

The connection should stay open for as long as the server is needed, and it must always be closed afterwards. The `cleanup` method closes it and shuts the server subprocess down:

```python
async def cleanup(self):
    """Clean up resources"""
    await self.exit_stack.aclose()
```

`main` invokes that method from a `finally` block, which means an error partway through a session still ends with a closed connection and a stopped subprocess. This abridged excerpt shows the structure:

```python
client = MCPClient()
try:
    await client.connect_to_server(sys.argv[1:])
    ...
    await client.chat_loop()
finally:
    await client.cleanup()
```